**Pulling individual pieces out of chart images with the Claude API**

*Our reporting tool receives charts as screenshots, and I need to cut out the legend, the axes and the bars separately. Do I need a dedicated detection model for that, or can Claude handle it?*

Claude can do the locating step. Given an image, it can find regions and label them, typically as bounding boxes, which are rectangles given by their corner coordinates. Chart elements are one such target, and so are tables, form fields and UI components. The same ability serves OCR pipelines, form extraction, UI element location and any job that acts on one region of an image.

Ask explicitly for pixel coordinates. Claude's spatial reasoning has limits, so check a few boxes by eye before automating the cropping.